"Knowledge and docs" is the connection type a Slack channel must have before Claude Tag can review documents there. A connection links the channel to an outside tool, and this type covers tools such as Google Drive, Notion, and Confluence. It is required because Claude reads both halves of the review through it: the documents under review, and the checklist or policy they are checked against. An admin can add the connection if the channel lacks it.